Win/loss reports, sales battle cards, earlier competitive analysis documents and prior competitive research can feed a new competitor brief when a knowledge base tool is connected. Mentions of competitors in sales or product channels, plus recent deal feedback involving them, can feed it when a chat tool is connected. Each lookup depends on its connection being present. Claude receives these instructions from the competitive-brief skill, part of the product-management plugin in anthropics/knowledge-work-plugins.